A practice owner keeps turning away referrals, and existing clients ask for estate and insurance help the team has no hours to give. Hiring is one answer; she wonders whether freeing up her current advisors' time is another.

Anthropic makes that case for Claude for Financial Advisors, its suite of connectors and workflow skills for research, prep and documentation. It cites Kitces research that a typical advisory practice spends only a sixth of its time in client meetings, with the rest going to work around those meetings.

According to Anthropic, when Claude handles administrative tasks like meeting prep, follow-up drafts and pipeline review, advisors can spend more of their time serving clients. Anthropic says practices can then expand their customer base and offer more of the services clients need, such as tax, estate, insurance and retirement planning.